**Design note: what goes where in an MCP `ToolResultContent`**

When the assistant calls a tool during Model Context Protocol (MCP) sampling, the user side hands the outcome back in a `ToolResultContent` block. The type is deprecated as of protocol version 2026-07-28 (SEP-2577) and remains in the specification for at least twelve months.

```ts
interface ToolResultContent {
  type: "tool_result";
  toolUseId: string;
  content: ContentBlock[];
  structuredContent?: unknown;
  isError?: boolean;
  _meta?: MetaObject;
}
```

The smallest valid block uses only the three required fields:

```json
{"type": "tool_result", "toolUseId": "call_abc123",
 "content": [{"type": "text", "text": "Weather in Paris: 18°C, partly cloudy"}]}
```

Unstructured output belongs in `content`. This array shares its format with `CallToolResult.content`, so it is not limited to text: images, audio, resource links and embedded resources are allowed as well.

Structured output belongs in `structuredContent`, which is optional. Its type is `unknown` and any JSON value qualifies, whether an object, array, string, number, boolean or null. One constraint applies conditionally: where the tool defined a `Tool.outputSchema`, the value SHOULD conform to it. Supplying `structuredContent` leaves `content` required.

The failure signal belongs in `isError`. Leaving it out is equivalent to false, which is why the Paris block above needs no flag. When a call fails, `isError` is true and `content` is typically where the error is described.

The remaining optional field, `_meta`, carries metadata about the tool result.